Installation of `ant`, the CLI used for Claude API sign-in, can follow any of three routes.

The curl script works on macOS, Linux and WSL:

```bash
curl -fsSL https://platform.claude.com/install/ant.sh | sh
```

Homebrew is an option on macOS:

```bash
brew install anthropics/tap/ant
```

A source install requires Go 1.26.11 or later:

```bash
go install github.com/anthropics/anthropic-cli/v2/cmd/ant@latest
```